**The rescale formula for Claude API coordinates**

`x_original = x * original_width / resized_width`, with the same form for y, converts a point on the image Claude processed into a point on the original. Clamp x and y to the resized width and height first. The resized size has to come from the limits of the model you called: the high-resolution tier for Claude 4.7 and later models, the standard tier for the rest. Using the wrong tier silently shifts every coordinate. In Python, for a standard-tier 1920x1080 screenshot:

```python
original_width, original_height = 1920, 1080
resized_width, resized_height = 1456, 819
x, y = 364, 546

x = min(max(x, 0), resized_width)
y = min(max(y, 0), resized_height)
x_original = x * original_width / resized_width    # 480.0
y_original = y * original_height / resized_height  # 720.0
```